A Claude refusal response, returned when the model declines a request, contains no field that marks it as billed or unbilled. The developer derives the answer from two pieces of evidence. The first is whether the model produced any output, since a refusal partway through a response is always billed. The second is `stop_details.category`, which settles the question when the refusal came before any output. Because Claude Platform's billed categories can change, this logic may need updating later.